**Pilot-derived cost projection**

A pilot-derived cost projection prices the full eval of a Claude-powered app from one input: the `usage` values that the runner recorded on the pilot's result rows. The pilot is an initial run of the eval, on a handful of inputs or on the whole set when that is cheap. Historical-log surveys and dataset medians are excluded from the projection. Figures built from them are routinely 2-4× off, since they do not reflect the mode flags, cache state, agentic turn count or retries that the eval runs.